**Procedure: working out an EFS path in five steps**

This procedure is for a company that Anthropic has approved to offer Enterprise Frontier Safeguards (EFS) to the customers it serves with Claude. The feature is in beta on select models. Under EFS, safety data lands in a bucket, an optional customer-managed key encrypts workspace data, and each request carries the ID of a user profile that identifies a customer or application.

1. **Classify the offering.** Apply the test for promptable and non-promptable offerings. If end users can send open-ended prompts and get open-ended output, the offering is promptable. Approval alone doesn't guarantee that a company can offer EFS for a promptable offering, so ask Anthropic before starting setup if there is any doubt.

2. **Complete the organization setup.** Terms, bucket and workspaces are handled once, and every path begins there.

3. **Recall Anthropic's instructions.** If Anthropic told you that your customers apply directly, you neither check nor mark eligibility, and each customer holds their own bucket and key. Follow the steps for onboarding a customer who applies to Anthropic.

4. **Otherwise, decide who holds the key and bucket.** When a customer holds them, that customer must be eligible, promptable offering or not.

5. **If you hold them, use the answer from step 1.**
   - Promptable: each customer must be eligible, so onboard each one.
   - Not promptable, on Claude Platform: no eligibility check applies, and one user profile covers the whole application.
   - Not promptable, on a cloud platform (Claude Platform on AWS counts as one): ask your account team first.